**How `/law-student:cold-start-interview` values study materials**

The `/law-student:cold-start-interview` skill in Anthropic's claude-for-legal law-student plugin singles out certain uploads. Among exam prep materials, it rates old exams from the same professor as "highest signal". It calls graded essays with professor feedback "gold" for the writing skill and the IRAC-practice skill, which grades essays in the IRAC legal-analysis structure. Past outlines are welcome from any subject, because their format transfers.